Claude Haiku impressed the BrainLogic team that used it in Zapia, their AI assistant for Latin American consumers. Anthropic's case study, which calls Haiku the smallest and fastest Claude model and states no version number, quotes Head of Engineering Juan Olloniego: "The reasoning is high quality for Haiku. We didn't expect smaller models to perform so close to the larger ones."